On his first morning at a logistics startup, Tomás is told that the team uses an Anthropic add-on for standups and code review, and he has a terminal open but no idea what to type. The add-on is the engineering plugin from the `anthropics/knowledge-work-plugins` GitHub repository, and installing it takes two commands run in order:

```bash
claude plugin marketplace add anthropics/knowledge-work-plugins
claude plugin install engineering@knowledge-work-plugins
```

The first line adds the repository as a plugin marketplace. The second installs one plugin from it, written as the plugin name `engineering`, an `@` sign, and the marketplace name `knowledge-work-plugins`. Tomás can then use the plugin in Claude Code, where it works even though it was primarily designed for Cowork.